Where should the key live, and what kind should it be, when a workspace on Claude Platform on AWS is to use your own encryption key? Look up the workspace's region and the AWS account hosting the organization, and create the key there. Then select Symmetric, Encrypt and decrypt, KMS as the origin of the key material, and Single-Region key. An AWS KMS key built this way matches the setup for CMEK, or customer-managed encryption keys.